Migration to Claude Opus 5.6 can be the very thing that makes a running conversation fail the prefix check, the Claude API's test that `system`, `tools` and messages before a resent thinking block haven't changed. The conversation might already contain an edit, or the move might call for one, with a changed tool definition as an example. If the check would fail, the conversation can either be finished on the current model without the migration changes, or continue with the API dropping the failing blocks.